**Q: Can `/portfolio-status` replace our matter management system and set priorities for the team?**

No, the skill rules out both. In Anthropic's claude-for-legal repository, the litigation-legal `/portfolio-status` skill lists making decisions among the things it does not do: it surfaces what needs attention, and the user decides priority. It also states that it does not replace a real matter management system (MMS), describing itself as "a working-memory rollup, not a system of record." The litigation-legal plugin's README takes the same position, saying that the plugin does not replace tools like LawVu, SimpleLegal or Onit and instead sits alongside them as a structured reasoning layer.